A long-haul truck driver has seen doctors in several towns and gets separate paperwork from his health insurance. When he wants to know something simple about his own care, he has to remember which office or which insurer holds the answer. He would like to ask in ordinary words and have everything in one spot.

Flexpa is built for this. Flexpa is a health data interoperability company, and its connector is listed in the Claude marketplace. The listing describes it as "All your health records, from your doctor's office to your health insurance, in one place." The connector brings a person's records together so that they can ask questions about their care in plain language. To start, the driver uses the Add to Claude button on the Flexpa listing and authorizes access, after which Flexpa retrieves his record directly from the source.